**Q: OK, so editing the settings file in my home folder does nothing for a Claude Code cloud session. How am I supposed to change a setting for one?**

You have up to two options. The first is to set an environment variable on the cloud environment that the session runs in. The second is to commit the key to your repository's shared project settings file, `.claude/settings.json`, which only helps in a Claude Code cloud session that reads that file. A session reads it if it started with one repository and none was added since. Some sessions load less of it: a cloud thread in a project applies none of the file's permission rules, hooks or `env` values, and a multi-repository session in an Anthropic-hosted environment reads only `enabledPlugins` and `extraKnownMarketplaces`.